The webinar "Plan First, Ship Faster: How CodeRabbit Built Agent Orchestration on Claude" makes an argument about where AI-assisted development costs the most. In its view the biggest cost is neither tokens nor model quality, but rework caused by misaligned intent, where an agent builds something different from what the developer meant. The webinar's page grants that AI coding tools helped engineering teams ship faster and adds that "faster doesn't mean aligned."